Asked to describe how she writes, an accountant named Helen says, "Friendly and professional." She wonders whether that is enough for Claude to draft emails that sound like her.

According to `voice-profile.md`, the shared file in Anthropic's Small Business plugin that records an owner's writing voice, it is not. The file calls "friendly and professional" useless because it describes every business email ever written. A voice profile has to be specific enough to imitate.

The file's worked example, for a sample owner named Ray Okonkwo, shows the level of detail. His sign-off is "Thanks, Ray" and never "Best," or his full name. His sentences are short, averaging 11 words, and his ask lands on line 2 or 3. The file says anyone reading that profile can write as Ray, and it sets this as the bar. Helen's profile would need equally exact entries drawn from her real writing.